**`prefix_binding_mismatch`, `pattern=tool_schema_changed`. Where do I look first?**

Look at the definitions of the tools that were already in the conversation. This report comes from the Claude API's preserved-thinking prefix check, which models such as Claude Fable 5.1 run to verify that nothing ahead of a replayed `thinking` block has changed. The pattern means that an existing tool's definition was edited mid-conversation.

The name of the pattern is narrower than its meaning. The API uses the same word for an edit to the `input_schema` and for an edit to the description, so the report does not say which of the two changed. Compare both fields for every tool between the earlier request and the failing one. A plain tool that was added or removed is reported separately, as `tool_set_changed`.